A reviewer opens a preserved-thinking report for an agent on Claude Mythos 5.2 and wants to know which Claude API fixes are proven. Each cause has a separate diff, so the answer is visible line by line. One diff shows the share of broken conversations and the first-break turn on both sides of the change, with an eval score if an eval was available. Another offers only a predicted effect. A third alters behavior and has nothing to test it with. Their tags are, in order, *applied and measured*, *proposed*, and *needs an eval*.